A developer cloning Anthropic's claude-cookbooks GitHub repository notices a file that lists $10,000,000 of cash in the bank and wonders whether someone committed a real company's finances by mistake. The file is `claude_agent_sdk/chief_of_staff_agent/output_reports/Q2_2024_Financial_Forecast.md`, and nothing real has leaked. It is a sample output report for the Chief of Staff agent example, which belongs to the Claude Agent SDK recipes in that repository.

The document is a Q2 2024 financial forecast for TechStart Inc, a made-up example company. Its figures, such as the $500,000 monthly burn rate, the 20 months of runway and the 120 enterprise customers, are sample data. The developer can read the file as an illustration of the example's output and should not cite its numbers as facts about an actual business.